Ten end customers who only use Claude themselves need ten user profiles, one apiece. If one of the ten also serves Claude onward to its own customers, that end customer takes two profiles and the total becomes eleven. This counting applies when you provide Enterprise Frontier Safeguards (EFS) to your customers through an offering whose classification is promptable.